The Friday recap routine in a Claude Tag direct message (DM) is a recurring instruction that has Claude draft the week's recap each Friday. The draft appears in the DM as a note, which is an artifact. Claude does not send it, so the user decides whether to forward the recap and who should receive it.